Hiring a line cook, restaurant owner Marcus has written twelve things he wants in a candidate. Some are dealbreakers, some separate good cooks from adequate ones, and some would just be pleasant extras. He doesn't know how to treat them differently.

In Anthropic's Small Business plugin, the hiring-screener skill sorts the job's requirements, which it calls the rubric, into three tiers, and it holds that the tier matters more than the wording.

- **Must-have:** absence disqualifies the candidate.
- **Should-have:** the real differentiators. These are weighted and scored, and the ranking comes from them.
- **Nice-to-have:** a small positive weight, never disqualifying.

For Marcus, the useful work is deciding where each of his twelve items belongs. An item placed in must-have removes anyone who lacks it, while the same item in nice-to-have only adds a little to those who have it.